Slack's own workspace and channel IDs are what Terraform needs to point at a Claude Tag channel, and they go in the `slack` argument of `anthropic_beta_claude_tag_slack_channel`. A Slack workspace is addressed by its `slws_` Claude Tag ID instead, placed in `id` on `anthropic_beta_claude_tag_slack_workspace`. (The Claude Tag API is in beta, for Claude Enterprise organizations only.) If the workspace you mean is a Claude Platform workspace, the Anthropic provider's resource for it is the unrelated `anthropic_workspace`.